Someone who keeps spotting the same recurring work in Claude may want to hand it off to something that continues running in the cloud. The Claude marketplace lists a plugin for that purpose, called Make. According to its page at claude.com/marketplace/plugins/make, it converts such repeated work into two kinds of cloud-running output: Make automations and AI Agents.